**I only care about one audio callback in the Zoom Windows Meeting SDK, so I figure my listener class can override just that one and skip the others. Fine?**

No. The Zoom plugin's architecture guide (in Anthropic's knowledge-work-plugins repository) says the listener must implement all of the interface's pure virtual methods. In step 2 of its pattern you write a C++ class deriving from the feature's event interface, which is named `I[Feature]Event` or `I[Feature]CtrlEvent`. For audio that interface is `IMeetingAudioCtrlEvent`, and one of its callbacks is `onUserAudioStatusChange`:

```cpp
class MyAudioListener : public IMeetingAudioCtrlEvent {
    void onUserAudioStatusChange(IList<IUserAudioStatus*>* lstAudioStatusChange) override {
        // React to audio events
    }
    // ... implement all pure virtual methods
};
```